**The Transcripts tab of an eval report**

The Transcripts tab, in the full viewer of an eval report for a Claude API application, renders the saved trajectories: the messages, tool calls, results and errors of each (case, rep), plus the grader's inputs and outputs. In the lite version of the report, the per-case rows link to those trajectories instead. Reading them shows whether an unexpected score reflects a fact about the model or a bug in the eval, and no re-run of the case is needed.